A personal benchmark for Claude should be built from your own work, kept small, and include items that Claude can't do yet. The items that Claude fails today are the ones that will show progress. The drafting prompt in the Claude Academy course "AI Fluency for Scientists" (beta) asks for such items directly:

```
Based on what you know about my work, draft a five-item benchmark that would show whether AI is getting better at the things I care about. Make at least two items hard enough that you would probably fail them today.
```